The `"summarized"` value of the thinking `display` setting in the Claude API replaces Claude's raw thinking with a summary in each block's `thinking` field. That summary preserves the key ideas. It is written by a different model from the one that did the thinking, and the thinking model is never given it. Token accounting doesn't follow the summary: output tokens are counted on the full thinking.